HTTP Basic authentication is the method that a Git host has to support for a self-hosted Claude Managed Agents server to use it. The host must accept `x-access-token` as the username and the token as the password. Beyond that requirement, the server has no support for SSH or for Git LFS. It also refuses redirects, which includes the redirect that a host issues for a repository that has been renamed.